**Is there something in Claude Code that can build me a shareable link to a filtered TRES Finance ledger view?**

Yes. The TRES Finance plugin for Claude Code, found in the anthropics/claude-plugins-community GitHub repository, includes a skill called `tres-ledger-link`. It builds a TRES Finance dashboard URL that opens the Transactions tab of the ledger with a precise set of filters already applied, such as date range, wallets, assets, tags, status and amount. You can forward the link to a customer or keep it to reuse yourself. The skill is meant to be used when you ask for a "ledger link", a "dashboard link" or a "filter URL", or when you ask to send a customer a link to some filtered view.